After linking his Claude Max plan to a Claude Console organization, a developer building a fitness-log summarizer wants proof that the monthly API credit arrived. He also wants to know the last day he can use it, and he has been estimating that date from his payment receipts.

The Console shows both. API credits included with Max, Ultra, and Team plans are listed on the Billing page at `platform.claude.com/spending/billing`, in the section named **Promotional credits**. The entry gives the amount along with the expiry date.

He opens that page for the linked organization and looks under Promotional credits for the Max credit, which is $100 USD a month. The expiry date is worth noting before he schedules a large summarization run, since unused credits end with the billing cycle (monthly on annual plans) and don't carry forward.